**The `fallback` block's position in an echoed assistant turn**

In the Claude API's beta Messages endpoint (`POST /v1/messages`), a `fallback` block divides an assistant turn into content produced before a fallback hop and content produced after it. Keep the block exactly where it appeared when you send that turn back, since the server depends on the boundary to validate the turn. With thinking runs on both sides, dropping the block merges them into one span the server cannot validate, so the request is rejected. Moving it into the middle of a single thinking run is rejected too. Between non-thinking blocks, its placement does not affect thinking validation.